**I ship an MCP App to several hosts. Is there any official effort around checking that it behaves the same everywhere?**

There is a workstream for that. The MCP Apps Working Group charter (initial version 2026-05-21) lists conformance and cross-host interoperability with the status In Progress. It covers three items: an official validator, public platform tests, and compatibility reporting. The champion is @idosal (Ido Salomon), and the charter sets no target date.

Because the status is In Progress, check the `modelcontextprotocol/ext-apps` issues and pull requests to see how far each item has come before relying on it. MCP Apps is the official extension for interactive user interfaces over the Model Context Protocol.